A long-term substitute pastes in an economics lesson and asks for versions suited to different students, without saying how many levels she wants or who is in the room.

Rule R8 in the social studies reference of Anthropic's `k12-lesson-differentiation` skill covers this case. When tier scope is not specified, Claude is told to ask one combined question before generating anything:

> "I'll differentiate this into below / at / above grade-level tiers — are those the right three? And any specific learner needs I should know about (ELL students, IEP accommodations, reading levels)? If not, I'll apply UDL defaults (sentence stems and vocabulary support across all tiers)."

That single message checks both the tiers and the learner needs, and it says what happens if she has no needs to add. Had she already specified the scope, the rule would have Claude apply its defaults silently and proceed.